A founder of a small software consultancy has a handful of inquiries sitting in her inbox and no sense of whom to call first. She wants the list put in order by how promising each person is for her business.

The lead-triage skill in Anthropic's Small Business plugin, found in the anthropics/knowledge-work-plugins GitHub repository, addresses this job. Its happy-path reference example works through sample leads for an owner whose ideal customer profile (ICP), meaning the kind of customer the owner most wants, is SaaS companies with 10–50 employees. The output opens with "Here are your 7 leads, ranked by priority:" and lists them by priority score. In that sample, Sarah Chen of Acme SaaS comes first at 78, Marcus Webb of Loop Analytics second at 64 and Priya Nair of BuildFast third at 51, while leads 4–7 score 30–45.